In the time chart of Anthropic's claude-tag-oncall plugin, "stuck" needs a stated threshold: no progress in the layer's own source for far longer than its typical step. For the largest time bucket and for every problem, Claude names the mechanism in that layer's own units: requests/s or ms per request for service time, bytes for a download or clone, attempts × timeout for a retry loop. A problem attributed to infra is described as specific to the subject or fleet-wide, with at least one comparison sample.